**`gateway_auth_header` in the Claude for Microsoft 365 manifest**

`gateway_auth_header` is a manifest setting that controls how the Claude Office add-in presents the gateway token on the LLM gateway path. An admin who sets it as follows changes the header that carries the token:

```
gateway_auth_header: authorization
```

With that value in place, the add-in sends `Authorization: Bearer <token>` to the gateway. Without it, the default applies, and the token goes in the `x-api-key` header with every request.